A team lead asks Yuki a fair question about the plugin she built for their support workflow: does it make the results any better? So far Yuki has been pasting the same prompts into two Claude Code sessions, one with the plugin and one without, and comparing the answers by eye.

The Claude Code command `claude plugin eval` is meant for this comparison. It lets a plugin developer write eval cases, which are test cases for the plugin, and compare the plugin's results against a run without the plugin. Yuki can turn her sample prompts into eval cases and show her lead that comparison.

It answers a different question from `claude plugin validate`, which checks a plugin folder for syntax and schema errors and prints `✔ Validation passed` when the manifest and component files parse.